**Required Knowledge Graph calls for ELA and science in `k12-lesson-differentiation`**

`k12-lesson-differentiation` is a skill in the anthropics/k12-teacher-skills GitHub repository that adapts an existing lesson into below, at and above proficiency tiers. Its Learning Commons Knowledge Graph reference file instructs Claude to complete the English Language Arts or science Knowledge Graph calls before drafting whenever the connector is available. Skipping them while connected is labelled a critical failure. Claude is also told to note any standard code that the existing lesson names, which for science means an NGSS Performance Expectation code, because the standard resolution step searches by that code when one is present.